**Review comments: a change plan for the Claude Enterprise MCP tunnel stack**

The plan under review adds a second Helm install and updates the runbooks for existing installs.

*Plan: "Call the Helm release `gateway-b` and run it from the current working directory."*
Please change both parts. A release name lacking `mcp-tunnel` produces Deployment, Secret and Job names that start with `<release-name>-mcp-tunnel`, here `gateway-b-mcp-tunnel`, and the documented commands won't find them. Use something like `mcp-tunnel-3` for the release and the namespace, and expect the certificates' Secret to share it. A separate directory is also needed so that the first install retains its `values.yaml` and `rendered.yaml`.

*Plan: "When the forward proxy's CA rotates, swap the certificate in our custom images afterward."*
One rebuild is missing. Ahead of the rotation, `forward-proxy-ca.crt` should carry old and new certificates together, followed by build, digest pinning and apply. After the rotation, repeat with the new certificate alone. The file holds two CAs at no other time.

*Plan: "Supply the setup token for every sync of the token-based Argo CD install."*
This is unnecessary. The setup component, which stores the certificates, makes no API call after its first successful run, and later syncs work with no token.

*Plan: "On the Argo CD install that uses our own CA, leave `setup.skip: true` permanently."*
Four exceptions belong in the runbook: a new CA (at its replacement sync), a new cluster, loss of the Secret that the component created, and a new tunnel ID or domain (at the correcting sync). Each takes one full sync with `setup.skip: false`, then a return to `true`.